**Tracing an `Mcp-Param-` header back to its tool parameter**

An HTTP request to a Model Context Protocol server over Streamable HTTP may carry a header like this one:

```
Mcp-Param-Region: us-west1
```

The client added it because the tool was called with the argument `"region": "us-west1"`. In MCP 2026-07-28 such headers follow the pattern `Mcp-Param-{name}`, and the `{name}` part, here `Region`, comes from an annotation written inside that property's own schema within the tool's `inputSchema`. The annotation is `x-mcp-header`:

```json
"region": { "type": "string", "x-mcp-header": "Region" }
```